**`claude-science serve` dies with `Sandbox unavailable:` and "bwrap was found on PATH at" my conda directory. It found it, so why refuse?**

Being on PATH isn't enough. In version 0.1.71 and later, the Claude Science desktop app for Linux (now closed; Claude Science is in Claude) runs bubblewrap and socat, its sandbox dependencies, only from the system folders that the message lists or from a copy you've approved. That message, and the variant `bwrap not found in` a list of folders, means bubblewrap isn't in a system folder. Install both with your distribution's package command, for example on Ubuntu or Debian:

```bash
sudo apt-get update && sudo apt-get install -y curl bubblewrap socat
```

Without administrator access, approve your own copy with the `claude-science sandbox approve` command that the message prints.